**Paying half price for Claude Haiku 5.5 tokens**

Take a labeling job whose input and output tokens would total $40 at the base rates of Claude Haiku 5.5. There is a way on Claude Platform to run the same tokens for $20, since one request path takes 50% off both what is sent to the model and what it generates. Neither side of the bill is excluded from the reduction. That path is the Batch API.